**Q: High effort in Claude Code means it burns tokens even on trivial stuff, right?**

Generally not. Effort level is the Claude Code setting that controls how much work Claude does on a request. According to Lydia Hallie's July 7, 2026 article "Choosing a Claude model and effort level in Claude Code," higher levels do make Claude more predisposed to double-check additional hypotheses or verify that its work is correct. She adds that Claude generally won't artificially inflate its usage on simple tasks at those levels. Hallie, who is on the Claude Code team, writes that the team pays close attention to "overthinking" during model training, because overthinking degrades effectiveness.